**Q: I started the reference MCP server for the commerce-agents Managed Agents merchant agent. I can just give the hosted agent the localhost address, can't I?**

No. The reference server listens at `127.0.0.1:8201/mcp`, and the Anthropic-hosted agent has to reach it through an HTTPS tunnel or your gateway. You start it like this:

```bash
python merchant-agent/managed-agents/merchant-mcp-server/merchant_mcp_server.py
```

The code lives in `merchant-mcp-server/`, inside the `merchant-agent/managed-agents` directory of anthropics/commerce-agents. It is a reference MCP server built over a `MerchantBackend`, and it is the part that a deployment replaces. The server's own README covers the tunnel or gateway setup.